`claude_plugin_version_created` is the broadest of three version-related plugin events on the Compliance API Activity Feed for Claude Enterprise organizations: it is emitted whenever a version is stored. Its neighbor `claude_plugin_updated` has a narrower trigger, the upload of a new version to a plugin that already exists. A change in the served version, meaning the version that members receive, is reported separately as `claude_plugin_served_version_updated`.